Getting an OAuth client ID with no involvement from the user is possible in MCP (Model Context Protocol) authorization through an option kept for backwards compatibility with earlier versions of the MCP authorization spec. Neither side is required to offer it, since both MCP clients and authorization servers have only a MAY for it, and protocol version `2026-07-28` marked it deprecated. The protocol behind this option is RFC7591, the OAuth 2.0 Dynamic Client Registration Protocol.